**Worked example: tuning the advisor nudge for two agents**

A team runs two agents on the Claude Messages API with the beta advisor tool, which lets an executor model consult a stronger advisor model mid-task.

**Agent A: coding requests on Claude Haiku 4.5.** The executor often skips the advisor. The basic remedy applies: if the first assistant turn contains no advisor call, send a short reminder, called a nudge, as another user message before the second assistant turn. The team adopts Anthropic's example text: "You have not consulted the advisor yet. If the task has a non-obvious design decision or a failure mode you haven't ruled out, call advisor now before committing to an approach."

Many requests are tiny edits that finish in two turns, though. In Anthropic's turn-2 tests, 98 percent of nudged Claude Haiku 4.5 attempts called the advisor right away, so trivial tasks would likely trigger needless consultations. The team raises `NUDGE_TURN`, the turn that the reminder precedes, from 2 to 3, and those tasks end before it fires. Gating on an existing task-complexity signal would have been the other option.

**Agent B: research on a Sonnet executor.** Logs show reliable advisor calls starting around turn 7. Anthropic found that 74 percent of Sonnet attempts nudged at turn 2 called immediately. On workloads whose first call normally came at turn 7 or later, a turn-2 nudge correlated with a drop of 3 to 4 percentage points in task performance. A browse workload with an 86 percent baseline call rate gained advisor use at no performance cost, but Agent B matches the late-calling pattern. The team sets `NUDGE_TURN` to 8.